If nothing appears for a while after your opening query in the Python MCP (Model Context Protocol) tutorial client, leave the process running rather than stopping it. Server initialization, Claude's handling of the query and tool execution all happen in that window, and a wait of as much as 30 seconds is expected. Later answers usually arrive sooner; the long wait is a trait of the client's first response.